# Troubleshooting Claude Approvals setup

Claude Approvals is a pull request check on GitHub, configured through the policy file `.claude/approvals.yml`. These entries cover obstacles met during setup.

## A failed check reads "This change breaks a policy file"

The policy file in the pull request is invalid. Repair it in that same pull request. The signal to merge is a comment from Claude saying that it "found the policy file in this change valid". The file belongs in a pull request of its own, opened from a branch in the repository.

## The `/claude-approvals` command is unavailable

This Claude Code command has Claude write or change a policy file. You type it at the Claude Code prompt in your repository and follow it with what you want. It has two requirements: Claude Code v2.1.331 or later, and feature-flag fetching. Check both.

## You cannot make the check required

Requiring the **Claude Approvals** check takes admin access to the repository on GitHub. For a private repository, a paid GitHub plan is needed too.

## You are unsure whether setup can begin

Confirm each prerequisite:

- Your Claude organization qualifies for Approvals.
- The organization has usage credits, which cover the model runs that a policy starts.
- The Claude GitHub App is installed on the repository.
- The app is linked to your Claude organization.
- You have permission to merge into the default branch, where the policy file must end up.